A platform engineer, Ravi, wants Claude in his data-pipeline channel on Slack to use a different Claude model from the rest of the company, and to run its work in a particular cloud setup. His current habit is to ask for both in each message.

Claude Tag has a setting for each. The Model setting chooses which Claude model handles sessions in a scope. The Environment setting chooses which cloud environment a scope's sessions run in. A scope is a channel, a workspace, or the whole organization, so Ravi's channel can differ from others.

Both are set at `claude.ai/admin-settings/claude-tag`, on the scope's page on the **Channels** tab under **Claude's access**. Most controls there need the Owner role or, on the Enterprise plan, the **Claude Tag Admin** permission.